**Q: I like how Claude Code works through a task by itself, but I want that behavior inside my own app. Is there something for that, or do I have to build the loop from scratch?**

You don't have to build it. The Claude Agent SDK, available for TypeScript and Python, lets you embed Claude Code's autonomous agent loop in your own application. The agent loop is the cycle in which Claude evaluates a prompt, calls tools, reads the results, and continues until the task is complete. The SDK is a standalone package, and it gives your code programmatic control over four things: the tools, the permissions, the cost limits, and the output.